**Declined turns in a Claude conversation**

A declined turn is a conversation turn that drew a Claude API response with `stop_reason` set to `refusal`. As long as it stays in the conversation, the same model keeps refusing on later turns. If `claude-opus-5-5` declined a turn, for example, follow-up requests to `claude-opus-5-5` that still hold that turn are refused too. Three fixes are available: remove the turn, rephrase it, or carry on with the model that answered the retry. For a message thread, the fix is to begin another thread.